"Will it talk to what we already run?" asks the IT lead at a furniture factory. His plant keeps orders in Oracle NetSuite, shares documents through Microsoft 365, uses a niche scheduling tool, and still has an old machine-monitoring box that can only dump a file each night.

The listing for Claude for Manufacturing, a plugin on the claude.com marketplace, gives three routes. Four systems are named outright: the plugin works with Microsoft 365, Oracle NetSuite, Infor M3 and Autodesk Fusion once they are connected. Anything else connects through custom-connector, one of the plugin's skills. When a system has no connector at all, the plugin runs on scheduled file exports.

For this factory, NetSuite and Microsoft 365 need connecting first, the scheduling tool is a case for custom-connector, and the nightly dump fits the scheduled file export route.